"Interview me first" is a phrase to include when asking Claude Cowork for a PRD (product requirements document). It turns a blank-page problem into a guided conversation. Cowork draws the problem, the users, the constraints and the metrics out of the product manager before it writes a word of the spec. In a full prompt the phrase can read: "Interview me first about the problem, who hits it, the constraints, and how we'd measure success."